A game-server developer edits the subagent JSON in his launch script, then picks up yesterday's conversation with `claude --continue`. The session opens, and he takes that as proof the edit is fine. The next fresh launch exits with `Error: Invalid --agents configuration:`.

Claude Code handles the `--agents` flag differently when reopening a session. With `--resume` or `--continue`, an inline JSON value is not checked and the session simply starts. A value read from a file, however, is checked on every launch, resumed or not.

To test an inline edit, he runs `claude` without `--resume` or `--continue`. For scripted runs he could move the definitions into a JSON file, which `--agents` accepts only with `--print` (`-p`) and only on v2.1.281 or later.